**What are `histchars`, `HISTFILE` and `INPUTRC` doing on the worker command?**

*The local worker command for self-hosted Claude Managed Agents has three odd variables. Why?*

```bash
histchars= HISTFILE=/dev/null INPUTRC="$HOME/.config/cma/worker.inputrc" \
  ant beta:worker poll --workdir "$HOME/cma-workspace"
```

They configure the shell behind the worker's `bash` tool so it runs each command as the agent wrote it. With `histchars=`, `!` isn't treated as a history reference. `HISTFILE=/dev/null` means no history file is read or written. `INPUTRC` names a file that turns off completion, which would otherwise consume each tab character in a command. That file contains:

```text
$include /etc/inputrc
set disable-completion on
```

Store it outside the working directory, because the agent's file tools could rewrite it there.